A resumed advisor turn on the Claude API begins with the work that was interrupted. For the beta advisor tool, the API runs the pending call to the advisor model and continues the executor model's turn in the new response. That response can end in `pause_turn` again, in which case the same step repeats: append the assistant message unchanged and resend with the same tool and beta header. With Resumable Messages (beta) enabled, continue using the resumption token, because a continuation without one can return a 400 error.